**Help desk questions from users of Claude Desktop v18.19841.1**

The answers apply to third-party (3P) deployments of Claude Desktop and describe the release of 2026-12-01.

**Why did my long Code session compact near 400K tokens when the model has a 1M-token context window?**
That became the auto-compact point in the Code tab for such models, and Claude Code showed a notice when it happened. Typing `/autocompact 1m` keeps 1M for that model.

**My older Code conversation on Foundry says the model isn't available. What do I do?**
Type `/model default`. With Foundry, `opus` changed from Opus 4.6 to Opus 5.5, except where an `inferenceModels` entry had `anthropicFamilyTier` set to `opus`. New Foundry sessions without `inferenceModels` started on Sonnet 5.5.

**Popups vanish before I finish reading them. Can I stop that?**
Open the Accessibility group that the release added to Settings, where popups can be made to stay until you close them. The same group has Dynamic conversations, and turning it off keeps every message of a long chat on the page.

**Why is my turn on an SSH host waiting?**
Your sign-in may be one that can't renew itself. A turn on an SSH host or in WSL could wait up to four minutes for an identity provider sign-in, and the notice at the bottom of the window stayed until you signed in. After a sign-in at launch, work left running on SSH hosts reconnected.

**A connector reconnected and now its calls are refused. Why?**
The app refused calls to tools that the server did not list at its last connection. Start a new session if the tools were renamed. If some are missing, wait until the server or gateway lists them all, then quit and reopen Claude.